A business development analyst at a mid-sized drug company spends her mornings working in Claude and her afternoons switching to other tools to check facts about compounds and programs her team might license. She wants the drug data to be available inside the same conversation where she drafts her memos.

The DrugBank plugin, listed in the Claude marketplace, is built for this. It brings DrugBank's Biopharma OS, DrugBank's biopharma intelligence product, into Claude. The listing describes it as "decision-ready biopharma intelligence for drug, target, and pipeline evaluation." DrugBank's stated aim is to let users make faster, defensible calls on drugs, targets and pipelines without leaving Claude.

To set it up, she opens the DrugBank listing in the Claude marketplace and selects Add to Claude. She needs an active Biopharma OS account to connect.